**Q: I'm new to the analytics API. The connector results show totals, but I'd like to see them per person or per product. Possible?**

Yes. Add `group_by[]` to the Claude API's beta Get Connector Usage endpoint, which requires a Claude Enterprise plan and an API key with the `read:analytics` scope:

```
GET /v1/organizations/analytics/connectors?date=2026-03-10&group_by[]=user_id
```

The supported dimensions are `user_id` (per member), `rbac_group_id` (per RBAC group) and `product` (per product surface). Anything else returns 400, and the parameter holds at most 100 entries. Each grouped row carries the requested dimension values as additional fields. Paging works as it does for ungrouped responses, by passing `next_page` back as `page`. Rows grouped by `rbac_group_id` can overlap and sum above org-level totals.